**My Claude Cowork task has been going for some time now. I don't have to sit and watch the window, right?**

Right. Tasks in Claude Cowork can run for a while, and how long depends on their complexity. Anthropic's Claude Cowork product guide says you can monitor a task if you want to, or close the window and come back when Claude is done. Keep in mind that the guide's system requirements also call for an active internet connection throughout the session.